Three of the tasks that Tomás sent Claude this morning came back "blocked", each after failing to reach the package registry his data team uses. He has been downloading the files himself and pasting them in.

Tomás works in a Claude project, one conversation in which Claude starts a parallel thread per task. Projects are in public beta on Pro, Max, Ultra, Team, and Enterprise plans. His threads are cloud threads, each a Claude Code cloud session, and the cloud environment controls what they can reach on the network. To change their network access, he configures that environment.

When several threads stall the same way, the cause is usually one gap in the project's setup. He fixes it once in the environment, sends a single thread to check the result, and then sends the rest of the work again as new threads.